**Q: Why would a newer web fetch version fall outside Legacy ZDR when the tool is listed as eligible? And which versions?**

The cause is dynamic filtering, the feature in which Claude writes and runs code to filter fetched content before it reaches the context window. Versions of Claude's web fetch tool from `web_fetch_20260209` onward use it, which includes `web_fetch_20260309` and `web_fetch_20260318`. For that reason they are, by default, not eligible for Legacy ZDR or EFS ZDR (ZDR stands for zero data retention).

You can turn dynamic filtering off by setting `allowed_callers` on the tool in your Messages API request:

```json
{
  "type": "web_fetch_20260309",
  "name": "web_fetch",
  "allowed_callers": ["direct"]
}
```

The tool's overall ZDR status is "Eligible", and restrictions apply to Covered Models.